**Tool runner executes three tools in a loop. Visible in OpenTelemetry or a black box?**

*I figured the SDK could only trace what it sends to the API.*

They can be visible. OpenTelemetry support in the Anthropic SDK has two sources of spans, a span being the record of a single operation in a trace. One is each request that the SDK sends. The other is each tool use that the tool runner runs. If the tool runner runs three tool uses, the SDK can emit a span for every one of them, on top of the spans for the requests. Both kinds are emitted in your application, sent on by your application's OpenTelemetry exporter, and shown in your observability platform nested in your own traces.